If you want to teach Claude a browser routine by recording your own steps, the side panel cannot be running as a Claude Cowork session, because recording is missing there. The feature exists only in the classic side panel of Claude in Chrome. Going back is possible whenever you like: with the panel open, use the three-dot menu at its upper right and choose the option labeled "Switch back to classic."